The full price list on the Claude Platform Pricing page includes batch discounts and prompt caching rates as well as base prices. For Claude Mythos 5, the Batch API discount is 50% on input and output. Its caching rates, per million tokens (MTok), are $12.50 for a 5m cache write, $20 for a 1h cache write and $1 for a cache read. Cache read pricing differs between models, so the Claude Mythos 5 figure should not be carried over to another model without checking the list.